A developer who wants to select text or follow a link from the keyboard in Claude Code's fullscreen mode can do so since the week of December 14–18, 2026, according to Anthropic's changelog. The starting point is an empty prompt. From there, Shift+Left brings up a cursor for selecting text, and once that cursor is on a link, Ctrl+] opens it.